Helper modules are the objects through which the Zoom Video SDK React Native wrapper offers its features, and `useZoom()` or the handler exposes them. The Video SDK React Native guide in the Zoom plugin, a partner-built Claude plugin in Anthropic's knowledge-work-plugins GitHub repository, says that the helpers include session, user, audio, video, share, chat, recording, transcription, phone, CRC, annotation and subsession. The guide introduces these twelve names with the word "include".